# One coordinate frame: pixel arithmetic for browser use

Some web content has no useful node in the accessibility tree. Canvas-rendered interfaces, embedded video, remote-desktop surfaces, heavily virtualized lists and elements inside cross-origin iframes often fall in this group. For them, Claude's browser use tool (`browser_toolset_20260801`) relies on coordinates: a supported model such as `claude-sonnet-5-6` looks at `screenshot` and `zoom` images and names a pixel, and the application's executor works out which frame that pixel lands in.

All such coordinates share one frame, the pixel space of a full-viewport screenshot. Position (0, 0) is the rendered page's top-left corner, with no window or desktop around it. Nothing in the toolset declares display dimensions. Claude deduces the viewport size from the screenshots it receives, which is why their size should stay constant.

Resizing is the application's job. The API rejects a toolset screenshot or zoom image that exceeds the model's image size limits and never downscales it. A stricter per-image limit takes effect once a request holds more than 20 images.

Suppose an executor captures 2400 × 1500 pixels and halves each screenshot to 1200 × 750. Claude's coordinates then describe the smaller image and must be scaled by the inverse factor before dispatch:

```python
FACTOR = 0.5  # applied to every screenshot before it is returned

def to_browser_pixels(target):
    return round(target["x"] / FACTOR), round(target["y"] / FACTOR)

to_browser_pixels({"type": "coordinate", "x": 640, "y": 310})  # (1280, 620)
```

A `zoom` call adds no step to this Python calculation. Its `region` is expressed in full-viewport pixels, and so is every coordinate Claude emits after seeing the zoomed image. If Claude zooms into a video player's controls and then clicks (640, 310), the executor neither adds the region's offset nor divides by the magnification.